The "No Video" table in the Zoom plugin's Meeting SDK troubleshooting guide ties three symptoms to possible causes. A black screen may come from denied permission, and the solution is to request camera permission. Video that does not start may mean the camera is in use, so other camera apps should be closed. Poor quality may come from low bandwidth, and the guide's advice there is to check the network.